**Briefing: Endform and its Claude plugin**

Endform is a service for teams that already have a Playwright test suite, meaning a collection of automated tests written with the Playwright testing tool. The service takes that existing suite and runs it in parallel, so that several tests execute at the same time. According to Endform's listing in the Claude plugin marketplace, this makes the suite run up to 10x faster. That figure is an upper bound and the listing's own claim. The listing gives Endform a second purpose as well, which is helping a team keep its suite healthy as the suite grows.

The Endform plugin connects an agent to this service. It is listed at claude.com/marketplace/plugins/endform. With the plugin, an agent can run a team's Playwright tests on Endform and find three kinds of problem test:

- Failing tests are those that do not pass.
- Flaky tests are those that pass on some runs and fail on others.
- Slow tests are those that take a long time to finish.

After finding such tests, the agent has two ways to deal with them. It can fix them, or it can quarantine them, which means setting them apart from the rest of the suite. The plugin also lets the agent verify user flows in a remote browser. A user flow is the sequence of steps a person follows through an application, and a remote browser is one that runs somewhere other than the local machine.